# Sandboxes and environments in Claude Tag

Every channel session in Claude Tag, Anthropic's Claude in Slack, runs inside a sandbox stocked with a standard set of tools. Some channels need more than that set: a language runtime, a database client, particular environment variables, or wider access to the web. The way to supply these is to give the channel an environment.

An environment is an organization-shared cloud environment. It is built once and then selected on a scope, which is a channel, a workspace, or the **Slack** page standing for the entire organization. Creating and selecting are both reserved for Owners, so even a channel manager cannot swap the environment of a channel they manage.

Three parts make up an environment:

- **Setup script.** This is a Bash script, and whatever it installs is already on disk when Claude begins work.
- **Environment variables.** These are written one per line as `KEY=value` and suit values that every session should see, like a deployment target or a feature flag. Credentials never go here.
- **Network access level.** This governs web access that needs no credential.

The scope determines reach. A selection on a channel affects that channel's sessions only. A selection on a workspace applies to each of its channels that has no choice of its own, and one on the **Slack** page extends to every workspace. For channels that share a naming pattern, such as `inc-*`, a channel rule assigns the environment and takes precedence over the setting on the workspace or **Slack** page the rule is for. Slack Connect channels are among the conversations that don't use rules.